**I've been treating the Activity Feed as a complete log of Security posture changes. Safe assumption?**

*My plan was to rebuild every control's attestation purely from stored events.*

That assumption will leave holes. The Compliance API's Activity Feed does not record every Security posture change, and this shows up in two ways. First, an attestation can be older than the feed's first activity for its security control, so a replay has nothing to start from. Second, in rare cases a change produces no activity at all.

If you keep these activities in a security information and event management (SIEM) store, compare them once a day with the Security posture endpoint's current results. That comparison surfaces the attestations that your stored activities lack.